Will an organization moved off the old global routing opt-out pay more for a model that predates Claude 4.6? No: standard pricing applies to those older Claude models, and the migration did not affect it. One caution concerns request code on the Claude API. Choosing `"us"` or `"global"` per call is supported only from Claude 4.6 onward, and an earlier model answers such a request with a 400 error. Calls to those models must leave out `inference_geo`.